A computer science student, Wei, has VS Code on her laptop and wants Claude available for a class project tonight. She would like a direct route to the right install page, with no browsing through lists.

The Claude Code extension has a link for VS Code that leads there:

```
vscode:extension/anthropic.claude-code
```

Wei opens this link, and on the page that appears she clicks **Install**. The extension adds a chat panel next to her files, where Claude can read and edit her project and run commands. Her VS Code must be version 1.94.0 or later, and she needs a Claude plan that includes Claude Code, or a Claude Console account if she pays for API usage. The page comes from an extension marketplace, which is third-party software that Anthropic doesn't endorse, maintain, or audit.